Counting the fetches behind one Claude Messages API response takes a single lookup in the data that also reports tokens. Open `usage`, go into its nested `server_tool_use` object, and read `web_fetch_requests`. The count is not a top-level usage field like `input_tokens` or `output_tokens`; it sits one level deeper. A value of `1` means the web fetch tool performed one fetch:

```json
"usage": {"input_tokens": 25039, "output_tokens": 931, "cache_read_input_tokens": 0, "cache_creation_input_tokens": 0, "server_tool_use": {"web_fetch_requests": 1}}
```